**On Claude Platform on AWS, my usage analytics call succeeds but some workspaces are missing. Why?**

Each request to the Usage and Cost Analytics API (beta) on Claude Platform on AWS covers only the workspaces in the region of the endpoint you called. To see workspaces in other regions, query those regions' endpoints as well and combine the results. The calls are authorized through the IAM actions `ListAccountUsage` and `ListAccountCost`.

Claude Models on Google Cloud (Anthropic managed) works differently, in case you also use it. There you send the calls to the organization-level base URL. `/usage` needs the `usageAnalytics.list` permission and `/cost` needs `costAnalytics.list`.